**`404` on `/team-chat/api/channel/*`**

A `404` on `/team-chat/api/channel/*` comes from a route mismatch between the old and new demo structure, according to the Team Chat troubleshooting guide in the partner-built Zoom plugin (anthropics/knowledge-work-plugins). New pages should use `/team-chat/user-demo` and `/team-chat/bot-demo`. If older UI still calls them, the backend should retain three compatibility routes: `/api/channel/list`, `/api/channel/messages` and `/api/channel/message`.